Claude API requests keep failing with HTTP 429, no `retry-after` header is present, and neither manual retries nor the SDK's automatic ones succeed. These symptoms fit an organization that has hit the monthly spend cap of its usage tier, where every attempt fails until access resumes. The error type cannot reveal the cause, because the pause is reported with the value that normal rate limits also use:

```json
"type": "rate_limit_error"
```